A podcast network produces show notes with three separate agents, one for research, one for drafting and one for fact-checking, held together by a home-made relay script. All three run on Claude Managed Agents, the fully managed agent harness that Anthropic launched in beta on April 8, 2026. The developer wants to try the platform's own way of running several agents together and asks which additional opt-in it takes.

Multiagent orchestration is the feature to look at. It entered beta on May 6, 2026, together with Outcomes, another Claude Managed Agents feature. Both were released under the standard beta header that all Claude Managed Agents endpoints already required:

```
managed-agents-2026-04-01
```

The podcast network's requests carry that value already, so neither multiagent orchestration nor Outcomes calls for a separate header. Both were beta features as of that date.